**Q: I assumed Claude Cowork was only handy for the recruiting part, and that onboarding is all on me once we've picked someone. Right?**

Not quite: Claude can keep going after the hire. In the Claude Academy nonprofit tutorial "Hire and onboard a new team member with Claude," once the operations manager has hired her development associate, Claude in Claude Cowork plans that person's first 90 days. The plan starts earlier than the first day of work, with the paperwork and setup that have to be handled before day one. When you have made your own hire, you can ask Claude Cowork for the same thing, a 90-day plan that opens with the tasks due before the start date.